Every night a job board rechecks hundreds of employer career pages to see which openings are still listed. The developer wants to submit the whole set as bulk work, and assumes that reading live pages would either be impossible that way or be billed differently.

Neither assumption holds. The web fetch tool, which lets Claude retrieve the full content of webpages and PDFs, can be included in Message Batches API requests. Web fetch calls made in a batch are priced the same as web fetch calls in regular Messages API requests. On the Claude API the tool has no additional charge beyond standard token costs for the fetched content.

Include the tool definition in the batched requests:

```json
{"type": "web_fetch_20250910", "name": "web_fetch", "max_uses": 5}
```

Put each career page's URL in a user message, since the tool cannot fetch a URL that appears only in the system prompt.